Before Claude can work with contracts held in Ivo, three conditions must be met: the Ivo account is a paid one, it includes Intelligence access, and the user has permission to the contract rooms in question. The connection itself is made with OAuth and the workspace's MCP URL. These are the requirements of the Ivo plugin in the Claude marketplace.